In the dcf-model skill from Anthropic's anthropics/financial-services repository, the present value (PV) of each projection year's cash flow is the unlevered free cash flow (FCF) multiplied by that year's discount factor. The skill illustrates the step with a Year 1 example that uses a weighted average cost of capital (WACC) of 10% and the mid-year period of 0.5:

```
PV of FCF = Unlevered FCF × Discount Factor

Example (Year 1):
FCF = $1,000
WACC = 10%
Period = 0.5
Discount Factor = 1 / (1.10)^0.5 = 0.9535
PV = $1,000 × 0.9535 = $954
```